**My config object for the Zoom Video SDK UI Toolkit is ready. What call actually starts the session, and how can I tell that it worked?**

Call `joinSession` with two arguments: the DOM element that serves as the container, and the config object holding the token, session name, user name and feature options. The minimal example in the ui-toolkit/web skill of the partner-built Zoom plugin (anthropics/knowledge-work-plugins) does it this way:

```javascript
uitoolkit.joinSession(document.getElementById("container"), config);
uitoolkit.onSessionJoined(() => console.log("Joined"));
```

Here `uitoolkit` is the object imported from `@zoom/videosdk-zoom-ui-toolkit`, and the container is looked up by its id, "container". After that call, the example registers an `onSessionJoined` listener, which signals that the session was joined successfully. Its callback simply logs "Joined" to the console.